"What am I supposed to type after the name, and what will I get back?" asks a QA analyst looking at a branch comparison command that a colleague wrote for Claude Code.

The `documentation-patterns.md` reference in the command-development skill of the plugin-dev plugin (GitHub repository anthropics/claude-plugins-official) assigns those answers to two parts of a slash command's documentation comment. ARGUMENTS describes each argument, with its type information, valid values or ranges, and defaults. EXAMPLES gives concrete usage, covering common use cases, edge cases and expected outputs.

The template shows them like this:

```markdown
ARGUMENTS:
  arg1: Description of first argument (required)
  arg2: Description of second argument (optional, defaults to X)

EXAMPLES:
  /command-name feature-branch main
    → Compares feature-branch with main

  /command-name my-branch
    → Compares my-branch with current branch
```

With these filled in, the analyst could read which argument is optional and see the expected result both with and without it.